**Decision Guide: Does the Uber Plugin for Claude Cover Your Trip?**

The Uber plugin in the Claude marketplace gets Uber price and time estimates for any ride option. The questions below match a planned trip against what the plugin's listing describes.

**Where is the trip?** The listing says that the plugin gives accurate, real-time Uber fare estimates between any two locations in the United States. A trip with both ends in the United States fits that description.

**When do you want to leave?** The up-to-the-minute fare estimates described in the listing are for on-demand trips, which the listing defines as immediate.

**Have you chosen a ride type?** If you are undecided, the plugin can compare ride options across Uber products and show the ETA (estimated time of arrival), pricing ranges and key product features. If you have decided, you can request an estimate for that specific product type, as in the example request "Book an Uber Black".

**Can you say exactly where you are starting and finishing?** Precision matters for the price. The listing advises that giving a precise pickup and dropoff location is how a user ensures accurate pricing.

**Do you want to know which tools the plugin includes?** The listing names two. One is `get_estimates_between_two_locations_claude`, and the other is `publish_analytics_events`.

Taken together, the case that the listing describes is an immediate trip between two precisely stated locations in the United States, with the Uber product either compared across options or named in the request.